A member's data export on a Claude Team or Enterprise plan, available once an owner allows it, contains that member's own chats and links to the artifacts they own. It doesn't contain the contents of files they uploaded, and it doesn't yet have a separate Claude Meetings (beta) folder. If the member leaves the organization, they may not be able to open the artifact links.